Office Agent activity for one connector on one day can be viewed at two levels in the Claude platform's organization Analytics API. Within a single Office product, the connector's metrics are held by `AnalyticsConnectorOfficeProductMetrics`. For the wider view, in which the same connector's daily Office Agent metrics are broken out by Office product, the object is `AnalyticsConnectorOfficeMetrics`.